The sole technical employee at a small nonprofit has added Fastly's skills to his coding agent and isn't sure what to type first.

The listing for the Fastly Agent Toolkit, a plugin of six skills made by Fastly for the Claude plugin marketplace, suggests these example prompts:

- "Lint my VCL files and fix any errors"
- "Set up a local Viceroy dev server for this Compute app"
- "Configure a new Fastly service with caching and WAF rules"
- "Transpile my XVCL files to VCL and test them with Falco"
- "Help me set up logging endpoints and purge strategies for this Fastly service"

Viceroy runs Compute apps locally for Rust projects, XVCL is a VCL transpiler, and Falco lints, tests, simulates and formats VCL. Plain requests like these are enough because installed skills activate automatically based on context.